# How to filter the results of `anthropic_beta_plugin_marketplaces`

The `anthropic_beta_plugin_marketplaces` data source belongs to the Anthropic Terraform provider, which is in public beta and is installed from the official source address `anthropics/anthropic`. It returns plugin marketplaces as a list of objects in the read-only `items` attribute. These steps narrow that list.

1. **Choose the owner.** Set `owner_type` to `organization` for the organization's plugin marketplaces, or to `user` for the personal plugin marketplaces of members.
2. **Choose where the Plugins come from.** Set `source` to `manual` for marketplaces whose Plugins are uploaded. Use `github`, `gitlab` or `public_git` for marketplaces synchronized from a Git repository. The value `directory`, which stands for Anthropic's own catalog, is one of the available values, but that catalog is never listed here.
3. **Cap the fetch if needed.** `max_items` sets the largest number of items to fetch. All items are fetched when it is 0 or unset.
4. **Add beta header values if needed.** Strings placed in `betas` go into the `anthropic-beta` header in addition to the provider's `betas`.

This block asks for at most 20 personal marketplaces synchronized from GitHub:

```hcl
data "anthropic_beta_plugin_marketplaces" "personal" {
  owner_type = "user"
  source     = "github"
  max_items  = 20
}
```

To find out whose marketplace each result is, read its `owner` attribute. That attribute has a nested `user` object, whose `user_id` is the member's User ID, and a nested `organization` object for which no attributes are listed.